**`platform_prepaid_credits_purchased` (Claude API compliance activity)**

`platform_prepaid_credits_purchased` records that prepaid credits were purchased for the organization, and is returned by `GET /v1/compliance/activities` in the Claude API. Its `currency` field is an ISO 4217 code such as "USD". Its `amount_minor_units` field is the amount of credit the purchase granted, expressed in the smallest unit of that currency. When `currency` is "USD", the number counts cents, not dollars.